An event coordinator is building a run-of-show document in Claude and needs the newest status from colleagues, who post in Webex spaces, where Webex messages are kept. Switching apps every few minutes breaks his concentration. The messaging features of the Webex Suite MCP, offered in the Claude marketplace as Webex for Claude, cover this. According to the listing, a user can search across all their Webex spaces and messages, read or send messages, create and manage spaces, and share or download files without opening Webex. He could follow the listing's example, "What's the latest update in the launch-readiness space?", naming his own space instead. When planning for next year begins, a request such as "Create a new space called 'FY27 Planning'" sets up a fresh one.